**How do I say no to a customer who wants a discount or a special exception without sounding cold? Does Anthropic's support plugin have guidance?**

Yes. The `/draft-response` skill in Anthropic's customer-support plugin has an approach for declining a request, and it applies to feature requests, discounts and exceptions alike. Start by acknowledging the request and the reasoning behind it. Be honest about the decision, and explain why it was made without being dismissive. Offer alternatives when that is possible. Finally, leave the door open for future conversation. The refusal itself is stated honestly, while the acknowledgment, explanation and alternatives shape how it is delivered.